A developer at a car-rental company wrote a shell loop to fetch page after page of session events from his roadside-help agent, then more code to split the indented result into records. With Claude Platform's `ant` CLI, both pieces are unnecessary.

List endpoints in `ant` auto-paginate, so the command walks through the pages itself. For parsing in a script, `--format jsonl` is the format to choose: every item comes out as a single line of JSON. Line-based tools such as `head` and `grep` then return complete items.

```bash
ant beta:sessions:events list --session-id session_01... --format jsonl | head -n 5
```

This prints the first five events, each one whole. Sessions are a beta resource, hence the `beta:` prefix on the command.